An overnight Python job at a language school collects what each Claude model can do. It already skips models that come back with no capability data, yet it can still crash on a missing value further down.

Python code that reads capabilities from the Claude Models API has two places where `None` can appear. The entire `capabilities` object on a model may be `None`. Even when it is present, individual entries inside it, such as `context_management.compact_20260112`, may be `None` too. The job needs a guard at each level:

```python
for m in client.models.list():
    caps = m.capabilities
    if caps is None:
        continue
    entry = caps.context_management.compact_20260112
    if entry is None:
        continue
    print(m.id, entry)
```

The first check protects every capability lookup, and the second covers that one optional entry.